**Reasoning between one lookup and the next**

A warehouse analyst named Priya scripts an agent that checks stock levels, reads the numbers, and then decides what to look up next. She wants Claude to reconsider after each result instead of planning only once at the start, and she has been hunting for a special opt-in flag to allow it.

Claude Sonnet 5.5 with adaptive thinking already works this way. The model may think before its first tool request, and it may think again between tool calls once it has read the tool results. This behavior is called interleaved thinking, and it requires no beta header. In the Anthropic Python SDK, Priya passes her tools alongside:

```python
thinking={"type": "adaptive", "display": "summarized"}
```

Thinking at each point is possible but not guaranteed. On every follow-up request she must return earlier assistant content, thinking blocks included, unchanged.